**Q: New to this. I want to see older versions of what an agent remembered. Is version history a separate permission on Claude Platform on AWS?**

It comes with `GetMemoryStore`. That AWS IAM action authorizes `GET /v1/memory_stores/{id}` and the `GET` routes beneath it: `/memories`, `/memories/{id}`, `/memory_versions` and `/memory_versions/{id}`.

Four other actions for Claude Managed Agents memory stores each map to a single route:

```text
CreateMemoryStore    POST   /v1/memory_stores
ListMemoryStores     GET    /v1/memory_stores
ArchiveMemoryStore   POST   /v1/memory_stores/{id}/archive
DeleteMemoryStore    DELETE /v1/memory_stores/{id}
```

If you also need to browse the list of stores, add `ListMemoryStores`. AWS CloudTrail logs every memory store route as a Data event.